The monitoring graph for a bank's internal risk portal plots how many Compliance API requests are left each minute. The line jumps around whenever the portal calls the Security posture endpoint, and the engineer suspects a logging bug.

The headers are reporting two different limits. Security posture requests are subject to the shared limit (600 requests per minute for each parent organization, across all `/v1/compliance/*` endpoints) and to the endpoint's own lower limit. On this endpoint, the `anthropic-ratelimit-requests-*` headers describe the limit that refused the request. If neither refused it, they describe whichever of the two has fewer requests left.

So `anthropic-ratelimit-requests-remaining` from Security posture does not always refer to the shared budget. The portal should log it together with `anthropic-ratelimit-requests-limit`, the per-minute budget, and keep Security posture readings in a separate series from those of other endpoints.